**Naming a tool inside `tool_choice`**

A `tool_choice` object with `"type": "tool"` takes a `name`, and the Claude Messages API then forces a call to that one tool:

```json
{
  "tool_choice": { "type": "tool", "name": "get_weather" }
}
```

Two conditions apply. The model has to accept forced calls, as Claude Haiku 5.5 does, whereas models such as Claude Opus 5.6 respond with a 400 error. The request also can't use manual extended thinking (`thinking: {"type": "enabled"}`), which rules out forcing regardless of the model.